**Customer tokens stopped billing after a swap: the fix**

Some customers of a Linked billing app (beta) are billed through their own access tokens, and others only through the app's own service account credential. When that account is replaced, the first group must be linked again, while the second can be left alone. Two checks come before any relinking: the back end has to authenticate as the replacement, and the replacement has to belong to the app's default workspace, where requests with customers' tokens run. In the Claude Console, this account is labeled **Operator service account**.